Early in a session, a freelance developer named Jonas told Claude Code to leave his client's generated files untouched. Hours later, after running `/compact`, Claude behaved as if it had never heard the request.

When an instruction disappears after compaction in Claude Code, there are two explanations. Either it was given only in conversation, or it lives in a file that loads on demand, such as a subdirectory `CLAUDE.md` or a rule with `paths:` frontmatter, and that file hasn't loaded again yet.

Jonas had only typed his instruction in chat. Adding it to `CLAUDE.md`, the persistent instructions file, makes it last, since the project-root file is re-read from disk after `/compact`. He can tell Claude "add this to CLAUDE.md" or edit the file himself through `/memory`.